**`onAudioData`, `onTranscriptData` and `onLeave`**

`onAudioData`, `onTranscriptData` and `onLeave` are callback registrations on the `@zoom/rtms` client used in the Zoom plugin's AI integration examples (anthropics/knowledge-work-plugins). The first delivers audio buffers and the second delivers transcript data; both call back with the arguments `(buffer, timestamp, metadata)`. The third holds cleanup code, such as closing a transcription connection or clearing a timer.

```javascript
client.onAudioData((buffer, timestamp, metadata) => {
  connection.send(buffer);   // connection: Deepgram live connection
});
client.onTranscriptData((buffer, timestamp, metadata) => {
  const text = buffer.toString('utf8');
});
client.onLeave(() => {
  connection.finish();
});
```